**Decision guide: browser `zoom` or computer `cursor_position` in the Claude Messages API**

Two actions in the Claude Messages API return information about the screen. They belong to different toolsets and answer different questions.

**If the question is "what does this small thing look like?", the action is `zoom`.** This browser action takes a `BrowserZoomInput` and sends back a screenshot of one viewport region, cropped and scaled up. It is meant for details such as small icons, buttons or text. Two fields shape the call:

- `region` must be present. It holds four numbers, no more and no fewer, in the order `[x0, y0, x1, y1]`. They are viewport pixels, the space that a full screenshot also uses.
- `tab_id` is an optional string or null that selects the tab. Leaving it out means the active tab.

```json
{ "region": [0, 0, 400, 200] }
```

**If the question is "where is the cursor now?", the action is `cursor_position`.** It is part of the computer toolset, its input type is `ComputerCursorPositionInput`, and it gets the cursor's current (x, y) pixel coordinate.

**To confirm that a block is a cursor lookup, check its fixed values.** A `ComputerCursorPositionToolUseBlock` has `"tool_use"` as its `type`, `"cursor_position"` as its `name` and `"computer"` as its `toolset_name`. Its `id` is a string limited by the pattern `^[a-zA-Z0-9_-]+$` to letters, digits, underscores and hyphens, and its `input` is a `ComputerCursorPositionInput`.

**To learn who asked for the lookup, read `caller`.** That field has type `ToolUseCaller` and distinguishes a call made directly by the model from one made by a server tool on its behalf.